Halfway through writing a chat bridge in TypeScript, Tomasz has three keys to declare and can't remember how they nest. His first draft lumps them into one flat object. He is building a two-way Claude Code channel, an MCP server that pushes chat messages into a Claude Code session, lets Claude answer through a reply tool, and relays permission prompts so he can approve tool use remotely.

The nesting has two levels. In the `Server` constructor of `@modelcontextprotocol/sdk`, both channel keys belong under `experimental`, and `tools` sits beside `experimental` at the top level of `capabilities`:

```ts
capabilities: {
  experimental: {
    'claude/channel': {},
    'claude/channel/permission': {},
  },
  tools: {},
},
```

Permission relay is for channels with a trusted sender path. Channels are a research preview feature that Team and Enterprise organizations must explicitly enable.